**A short deadline copied onto a streaming call in Java**

Code that moves a Claude API call from non-streaming to streaming may carry its old deadline along. With the Anthropic Java SDK, that deadline still applies: any stream lasting longer than the whole-request duration is cut off, even if data keeps coming. When the intent is to limit only periods without data, the right tool is a read limit such as `Timeout.builder().read(Duration.ofMinutes(15)).build()`, and not a whole-request `timeout` like `Duration.ofSeconds(30)`.